A developer experience engineer supports a team whose members have different habits: some start coding tasks in the browser, some in the desktop app, and a few from their phones. He is estimating effort and fears he must build a separate setup for each.

He does not. With Claude Code self-hosted environments, which run Claude Code sessions on an organization's own infrastructure, sessions from every supported surface route to the same environment. Anthropic lists the web, mobile, desktop and routines as places a session can start. The organization sets the environment up once, and it works wherever the team starts a session. His estimate needs to cover one environment, and browser, desktop and phone users will all have their sessions sent to it.